**Q: What's in the message that escalation-flagger drafts?**

In Anthropic's claude-for-legal commercial-legal plugin, the escalation-flagger template starts with three header lines:

```markdown
**Escalating to:** [name]
**Via:** [Slack #channel / email / meeting — per `~/.claude/plugins/config/claude-for-legal/commercial-legal/CLAUDE.md`]
**Urgency:** [deadline if there is one]
```

The channel comes from that file, the team's practice profile. After a greeting, the body gives one sentence of deal context and a plain-English paragraph covering what the counterparty wants, why it falls outside the standard, and what the risk actually is. Next come an exact quote from the contract, a quote from the playbook, the options, and a brief recommendation. It closes with a decision-by date, if there is a deadline, and a link to the full review memo.